Renata runs a small catering business, and most of her day passes in email: clients asking about menus, suppliers confirming deliveries, long back-and-forth exchanges about event dates. She wants help writing responses, getting the gist of long conversations, and locating old messages without scrolling for them.

The Gmail connector in the Claude marketplace on claude.com fits this need. A connector links an outside service to Claude, and this one links Gmail. Its listing sums up what it does in one line: "Draft replies, summarize threads, & search your inbox." Those three abilities match Renata's three chores. To set it up, she opens the Gmail listing at claude.com/marketplace/plugins/gmail and selects "Add to Claude." She can then ask Claude to draft an answer to a client, condense a supplier thread, or look through her inbox for a message.